**Splitting off from an earlier point in a Claude conversation**

Going back to an earlier spot in a conversation and splitting off from there can't currently be done on accounts where Claude Cowork and chat have become one entry point. The missing capability is branching. Pro, Max, and Ultra plans get this merged Claude experience in stages and can't return to separate "Chat" and "Cowork" options once they have it. Team and Enterprise plans have it when Chat and Cowork unified is on.